**Can I delete the `if (!f.downloadable) continue;` line at the top of our Managed Agents download loop? It looks like needless defensiveness.**

Leave it in. When you scope `client.beta.files.list` to a Claude Managed Agents session, `files.data` holds two kinds of entries together: the outputs the agent wrote to `/mnt/session/outputs/`, and the input files you mounted into the session through `resources`. The check skips whatever is not downloadable, so the loop only fetches entries that are.

```typescript
const files = await client.beta.files.list({
  scope_id: session.id,
  betas: ["managed-agents-2026-04-01"],
});
for (const f of files.data) {
  if (!f.downloadable) continue; // mounted inputs are listed too
  const resp = await client.beta.files.download(f.id);
}
```

A session started with a mounted `data.csv`, for instance, has that input in its listing next to the agent's results. The code above is TypeScript and uses the `managed-agents-2026-04-01` beta.